**Q: Patched binary or old release of Claude Code: do server-managed settings still hold?**

They can't be relied on in either case. Server-managed settings are the organization-wide policy that Claude for Teams and Claude for Enterprise Owners set in the claude.ai console, and the Claude Code client is what fetches and applies them. Anyone who is able to run a modified Claude Code binary can bypass any client-side control, and server-managed settings fall into that category. Old releases are a separate gap: a version of Claude Code from before server-managed settings existed neither fetches them nor applies them, so a user on such a version runs without your policy.